**/design-sync and the handoff to Claude Code**

`/design-sync` is a command that pulls in a user's design system, so that everything built in Claude Design starts from the user's existing components.

```
/design-sync
```

It is part of what Anthropic described as easier movement between Claude Design and Claude Code with work kept in sync. At the other end of the process, a design that is ready to become software can be handed off to Claude Code. Claude Code continues from the existing work instead of starting over from a screenshot.